Files copied, nothing restarted: a contractor maintaining a ski resort's lift-maintenance assistant wonders whether his machines noticed the change. He runs a Claude Enterprise MCP tunnel with Docker Compose on several hosts, supplied the server certificate himself, and has just deployed one signed by a new certificate authority (CA).

He may continue only when every host meets one of two conditions. The first is a log line. From the host's deployment directory, he runs:

```bash
docker compose logs --since 1h mcp-proxy
```

The output must show `TLS certificate reloaded` with a time later than his copy of the new files, so an earlier line doesn't count. The second condition is that he created that host's containers again after the copy. Either one is enough for a given host. When all hosts qualify, he tests the tunnel with a tool call.